**Q: I assumed the Breezing connector gives Claude a separate, special-purpose API, different from what our team works with. Correct?**

No. Breezing, the crypto accounting software, gives Claude the same Public API that your team uses behind the Breezing dashboard. Through that API, Claude can list eight kinds of records: companies, wallets, transactions, balances, contacts, rules, reports and tasks. A finance team could, for example, ask Claude to list a company's wallets or its contacts. Access still depends on the Breezing API key you supply, which is scoped to the companies you choose, and destructive actions remain in the dashboard because the connector never deletes records.